**The `mid-conversation-tool-changes-2026-07-01` beta header**

`mid-conversation-tool-changes-2026-07-01` is the beta header that requests include to use mid-conversation tool changes:

```
anthropic-beta: mid-conversation-tool-changes-2026-07-01
```

With it, a developer can add tools or remove them between the turns of a conversation while the prompt cache is preserved. The beta opened on July 24, 2026, for four models: Claude Fable 5, Claude Mythos 5, Claude Opus 4.8, and Claude Opus 5.